Image padding on the Claude API is added only along the bottom and right edges, after any resizing. The coordinate origin `(0, 0)` is the top-left corner, so padding leaves it where it was. Mapping Claude's pixel coordinates back onto the original image therefore takes only a linear rescale on each axis, one factor for x and one for y, based on the resized dimensions before padding.